**Q: `computer_20250124` errors on Claude Haiku 5.5. Replacement? We also run on Amazon Bedrock.**

Switch to `computer_toolset_20260801`. The older computer use tool version, `computer_20250124`, returns an error on Claude Haiku 5.5, which is a breaking change from Claude Haiku 4.5. For your Amazon Bedrock deployment there is a second option: `computer_20251124` also works with Claude Haiku 5.5 on that platform. That alternative is tied to Amazon Bedrock, so treat `computer_toolset_20260801` as the general replacement. While you're updating tools, note that Claude Haiku 5.5 also gains the browser use tool, which is new compared with Claude Haiku 4.5 and requires no changes to existing code.